**Handling plugin error categories in the Agent SDK**

Code that branches on why a plugin failed to load in the TypeScript Agent SDK needs a fallback, because categories like `path-not-found` and `manifest-validation-error` belong to an open set and unknown ones count as generic failures. The category is the `type` field of a `plugin_errors` entry on `SDKSystemMessage` (Agent SDK v0.3.283 onward). Beside it sit `message` for display, `plugin` for the ID or positional tag, and an optional `path`.

```typescript
import { query } from "@anthropic-ai/claude-agent-sdk";

for await (const message of query({ prompt: "Hello" })) {
  if (message.type === "system" && message.subtype === "init") {
    for (const err of message.plugin_errors ?? []) {
      if (err.type === "path-not-found") console.error("Check path:", err.path);
      else console.error("Plugin failed:", err.plugin, err.message);
    }
  }
}
```